**I'm new to MCP. Where are the protocol proposals actually stored, and how can I see how one changed over time?**

Model Context Protocol (MCP) proposals are called Specification Enhancement Proposals, or SEPs, and their files live in the `seps/` directory of the modelcontextprotocol/modelcontextprotocol repository on GitHub:

```
https://github.com/modelcontextprotocol/modelcontextprotocol/tree/main/seps
```

To trace how a proposal evolved, read its file's git history, which is the record of the proposal. For a SEP's current state, check the `Status` field in the file itself. That field is canonical, and the matching pull request label is there for filtering. The same directory holds `TEMPLATE.md`, the template that gives a SEP its structure.